**My Google Drive has years of unsorted files and I never get around to cleaning it up. Is there a Claude tool that can do the sorting for me?**

Yes, Claude in Chrome, Anthropic's browser extension, handles this job. It looks through your Google Drive, builds a folder structure, and moves files into the folders where they fit. Along the way it flags duplicates and old files so that you can decide what happens to them. Your part shrinks to reviewing the results and approving changes. It suits the usual kinds of Drive clutter, such as downloads that were never filed, documents other people shared with you, and old project folders mixed in with stray screenshots. Claude can work through all of that while you do something else.